The `legal-builder-hub` cold-start interview, the onboarding skill of a community-skill plugin in the anthropics/claude-for-legal repository, offers a quick setup that takes about 2 minutes. It collects the user's role and practice area or areas. It also supplies working defaults for three things: the registry watchlist, the update cadence, and the allowlist that gates installs, which is permissive by default. The longer alternative is the full setup.